**Two `wait` calls in a single response, with `timeout_seconds` of 120 and 300. Which limit applies?**

The smallest, provided the response contains nothing but `wait` calls. In an async tools loop on the Claude Messages API, your application does the waiting. It holds until the first running call finishes, or until the smallest of your own maximum and the calls' integer `timeout_seconds` inputs runs out. With a maximum of 600, that is 120 seconds. In Python:

```python
limit = 0
if all(call.name == "wait" for call in calls):
    timeouts = [call.input.get("timeout_seconds") for call in calls]
    limit = min([MAX_WAIT_SECONDS, *(t for t in timeouts if isinstance(t, int))])
```

Had the response mixed `wait` with another tool, `limit` would stay 0: the loop collects calls that have already finished and answers everything right away.